**Disable operator-only tokenless authentication: API name and effect**

`disable_operator_only_auth` and **Disable operator-only tokenless authentication** refer to one Linked billing setting: the first is its API name, and the second is its Claude Console label. With the setting on, a linked customer's own OAuth access token becomes the only credential able to bill them. A bug that names the wrong user profile can no longer charge the wrong customer. The trade-off is that all customer requests then rely on token refreshes. Enable it once every customer's requests already use their own token. Linked billing is part of the Claude Platform OAuth beta.